To have a script check a Claude Code subagent's Bash commands, declare the check inside the subagent's own definition file. The frontmatter below grants Bash and sends Bash calls to `./scripts/validate-readonly-query.sh`:

```yaml
---
name: db-reader
description: Execute read-only database queries. Use when analyzing data or generating reports.
tools: Bash
hooks:
  PreToolUse:
    - matcher: "Bash"
      hooks:
        - type: command
          command: "./scripts/validate-readonly-query.sh"
---
```

Because the script catches common SQL write keywords and nothing more, a read-only database account is still required. The mechanism shown is a `PreToolUse` hook, here on the `db-reader` subagent.